Memory stores are the only resources, and user messages the only initial events, that a self-hosted Claude Managed Agents server accepts for timed agent runs. A developer planning a recurring job around an uploaded file or a repository will find both ruled out. Apart from these two restrictions, the procedure matches the hosted service once the client has been pointed at your server. The object being created, and the one these limits apply to, is a scheduled deployment.